Home office and vehicle deductions, depreciation / Section 179, the self-employed health insurance deduction and the QBI (qualified business income) deduction are all absent from the calculation. So are retirement contributions to a SEP-IRA or Solo 401k, any net operating loss carried forward from a prior year, and state and local income taxes. Together these eight items are the stated exclusions from the quarterly tax estimate of tax-season-organizer, a skill in Anthropic's small-business plugin.